A developer runs a travel-planning agent on the Claude API, and users complain that itineraries take too long to appear. Her only evidence so far is a stopwatch and a few manual tries. She would like a worked example of measuring an agent's speed before she touches her own code.

The Claude Cookbook has a runnable notebook for this, titled "latency optimization on the Claude API". It lives at https://platform.claude.com/cookbook/latency-optimization-latency-optimization. Latency means the time a model takes to process a prompt and generate an output, and the notebook builds a latency eval (an evaluation of that time) for a sample agent.

Because the notebook is runnable, she can open the link, execute it and follow how the eval is built. It starts from its own sample agent, so it shows her the method on a working example that she can study before measuring the travel planner.